**Q: We export Cowork events to our OpenTelemetry collector. How can I find out which tools people actually use and which ones keep failing?**

Look at the tool result events. Cowork, which exports activity through OpenTelemetry (OTel) on Team and Enterprise plans, includes tool result events in that export, and analyzing them reveals tool usage patterns across your organization. From those events you can identify four things: the most frequently used tools, their success rates, their average execution times, and their error patterns.

If you want to read the text of a failed tool's error message, note that it lives in the `error` attribute on the tool result event, and it is covered by the `toolDetails` content capture category, the setting that governs tool arguments and related details.